The Zoom plugin is a partner-built Claude plugin for planning, building and debugging Zoom integrations, found in the anthropics/knowledge-work-plugins repository. Its team-chat security guidance sets a rule for webhook payloads, meaning the data carried in a webhook request: "Treat webhook payloads as untrusted input; validate fields before using them." A Zoom Team Chat integration that follows the rule checks a payload's fields first and uses them afterward.